Domain for Anything by WeInc is a Claude marketplace plugin for putting a domain the user owns on a page they already use. It provides nine tools, listed here in alphabetical order: `connect_my_domain`, `disconnect_my_domain`, `import_page`, `is_my_domain_working`, `is_this_domain_free`, `my_domains`, `my_websites`, `point_my_domain` and `publish_website`.